Searching his TypeScript codebase before an upgrade, Daniel finds a lookup table that pairs client identifiers with transports, plus a constructor setting whose value nothing ever reads. Both came from starter code, and he is unsure how much work they represent.

SEP-2567 (created 2026-03-11, status Final), which removes sessions from the Model Context Protocol (MCP), lists both patterns in its automated survey of 1000 randomly sampled open source MCP server repos. In the survey, 3.5% used `Map<sessionId, Transport>` routing, which is TypeScript SDK boilerplate; a sessionless SDK transport removes it. Another 2.8% touched the session only in transport setup, with a `sessionIdGenerator` that was never read; the migration is to delete that one constructor option. SEP-2567 does not count either among the categories that use the session ID for application semantics, so Daniel has no application state to redesign for them.